Both `cmek_operation_unsupported` and `cmek_not_ruled_out` are codes that the Claude Tag API can attach to a `400` when an organization uses customer-managed encryption keys (CMEK). Such an organization can't add repositories or plugins to a Bundle through this API. Adding or updating a credential or a domain entry is refused as well. The next step is to ask the Anthropic account team what the organization can change. The API is in beta and available to Claude Enterprise organizations only.